**`modelCatalogEnabled` and `modelCatalogUrl`**

These two settings, added in Claude Desktop v2.110.0 (2026-09-15) for third-party (3P) deployments, govern the model catalog, the signed Anthropic document that supplies names, descriptions, and thinking or effort options to the model picker. `modelCatalogEnabled` set to `false` keeps the app's built-in labels and makes no catalog request. `modelCatalogUrl` fetches the catalog and its signature file from a mirror inside your network instead of `downloads.claude.ai`. A mirrored document is still verified against the key built into the app.